**Q: Mid-task in Claude Code I often need a quick lookup, such as finding where something lives in the repo. I hate that all the searching clutters my session. Any trick?**

Delegate the lookup to a subagent. In Claude Code, a subagent runs in parallel with your main agent and has a completely separate context window, meaning its own working memory space. It suits tasks where you only need the answer, for example:

```
where are the authentication endpoints located?
```

The subagent does the work of finding out and returns just a summary to the main agent. Since file reads and tool call results normally take up context space, handing that work to a subagent keeps your primary context clean.